# Questions and answers about Agent Skills as an open standard

**What kind of thing are Agent Skills?**
They are a format, one that is lightweight and open. The format offers a standardized way to give AI agents new capabilities and expertise by extending them with specialized knowledge and workflows.

**Who created the format?**
Anthropic developed it originally and released it as an open standard.

**Does a skill work only in Anthropic's products?**
No. A growing number of agent products have adopted the format, and a large number of AI tools and agentic clients support it. A skill that is built once can be used across any skills-compatible agent, a benefit known as cross-product reuse. The reuse applies to agents that are compatible with the format.

**What does a team gain by writing a multi-step task as a skill?**
It gains a repeatable workflow. Agent Skills turn multi-step tasks into procedures that are consistent and auditable. Combined with cross-product reuse, this means that one written procedure, for instance the steps of a legal review, can be followed in each skills-compatible agent that the team uses instead of being built again for every tool.

**Can people outside Anthropic contribute to the standard?**
Yes. The Agent Skills standard is open to contributions from the broader ecosystem.

**Where does discussion happen?**
There are two venues: the GitHub repository at github.com/agentskills/agentskills, and Discord.